**Worked example: a hypothetical session with Rori**

Rori is the math tutor that Rising Academies built with Claude for students in Sub-Saharan Africa. The session below is imagined, and each step shows a behavior reported in Anthropic's customer case study, which does not name the Claude model version used.

1. **The lesson begins as text.** The student has a pay-as-you-go data plan. Product Manager Owen Henkel said people in many of the organization's regions buy data in small amounts, perhaps one gigabyte for a dollar. Because text uses significantly less data than video, the format stays affordable where video would be cost-prohibitive.

2. **The level fits the student.** Rori works from actual ability rather than nominal grade level. Henkel called teaching at a student's current level, with practice opportunities and immediate feedback, "one of the few approaches that consistently works," and said robust evidence supports it.

3. **The student answers in their own words.** Rori draws on a mix of pre-written lesson plans and dynamically generated conversation. Claude evaluates the open-ended response and recognizes a correct answer even when its formatting varies, which the case study considers more effective than traditional multiple choice.

4. **The student drifts off topic.** Claude applies retrieval augmented generation (RAG), which bases a reply on retrieved material, to keep the exchange appropriate and educational, then redirects to the learning objectives.

5. **Talk turns to mistakes.** Claude powers discussions about learning mindset, normalizing errors and setting goals. Throughout these interactions, the system incorporates strict safety guardrails designed specifically to protect young users.